**I found a method in Zoom's native Video SDK docs, so I figured it has to be callable from Unity too. Am I just missing something?**

Not necessarily, because an API listed in the native SDK docs may not be available in the Unity wrapper, the layer that exposes the Zoom Video SDK to Unity. The "Unity Common Issues" guide in the Zoom plugin, part of Anthropic's knowledge-work-plugins repository, says to confirm that the API exists in the Unity wrapper reference, not just in the native SDK docs. If the feature turns out to be one the wrapper does not support, the guide's advice is to implement fallback logic for it.